**Standard data retention** is the setting a Claude workspace needs before a customer-managed encryption key (CMEK) can be attached to it, when the organization uses legacy zero data retention (Legacy ZDR). A key needs a workspace that retains data. Until the workspace is switched, the attach is refused with this message:

```text
CMEK keys can only be attached to workspaces in this organization that have inference data retention enabled.
```

The retention change comes first, and attaching the key comes after it.